**Folders in a Claude Desktop on 3P import**

Folders aren't connected to any project or task when Claude Desktop on third-party (3P) imports an export file from another device. Folder trust also limits what arrives: the import brings in a Code session or a Code scheduled task only if the new device trusts its folder. A Code session that the user started without choosing a folder has a private folder, which the new device normally doesn't trust, so the import leaves that session out.